# How to Connect HealthEx to Claude

The HealthEx connector links Claude to your personal health records. It is offered to Claude Pro, Max, and Ultra users in the United States. Your part of the setup takes a few minutes.

**Before you start,** gather a phone, a valid US government ID, and the logins for your health portals. Use Claude.ai or the Claude Desktop App, because the Claude Mobile app cannot complete the initial connector setup.

1. Open Settings > Connectors, find "HealthEx", and click "Connect".
2. Decide whether to grant Claude permission to access HealthEx.
3. In the HealthEx flow, click get started and then Verify with CLEAR, the identity check that HealthEx uses. Expect to enter a phone number and email address, take a selfie, and photograph both sides of your ID. A text code or QR code moves you to your phone, and you return to the desktop automatically afterward.
4. Give two authorizations. The first lets HealthEx access your records on your behalf for up to 1 year. The second lets Claude connect to that data for up to 1 year in conversations that access the HealthEx MCP server. You can withdraw consent or disconnect the connector whenever you like.
5. Log in to your health portals, add any missing providers, and review the complete list.
6. Click Access Records. HealthEx starts retrieving and preparing the records in the background, which takes 10-30 minutes depending on their type and size.
7. Click Finish and Return to Claude.

An email arrives once your records are connected to Claude, and you can begin your first conversation then.